Anthropic's security boundary for self-hosted sandboxes in Claude Managed Agents (beta) stops at the sandbox, the environment you run where the agent's tools execute. Anthropic secures session and work queue integrity, multitenant isolation and agent-context minimization. Inside the sandbox, how one tool execution is isolated from another is entirely your responsibility, and Anthropic cannot provide that isolation for you.